**Q: Every time I restart the MCP Inspector container, my servers are gone and I have to redo OAuth. What am I missing?**

You're missing a volume. In the Docker image, the MCP Inspector keeps its server list, OAuth state and secrets under `/home/node/.mcp-inspector`. That path sits in the container's writable layer, so `--rm` discards it and each run starts empty. Mount a volume there to keep the data:

```bash
docker run --rm -p 127.0.0.1:6274:6274 \
  -v mcp-inspector-data:/home/node/.mcp-inspector \
  ghcr.io/modelcontextprotocol/inspector
```

This has a side effect: mounting the volume turns on file storage of secrets. They are written to `secrets.json` on the volume, and that file is plaintext unless you supply a key. Pass the key as a file, using `MCP_INSPECTOR_SECRET_KEY_FILE`.